**MCP servers in Claude for Healthcare**

Claude for Healthcare, Anthropic's experimental healthcare plugin, connects five hosted MCP (Model Context Protocol) servers through its `.mcp.json` file: CMS Coverage, ICD-10 Codes, NPI Registry, Clinical Trials and PubMed. None of the five needs any setup. The plugin also bundles a single local server named `fhir`, which runs on the user's own machine. Documentation for that local server is in `servers/fhir/README.md`.